**Glossary: four terms in Claude batch content moderation (Claude API, Python)**

*Batch moderation.* The practice of placing multiple user-written messages in one prompt and having Claude pick out those that fall into an unsafe category such as hate or violent crime. Its purpose is lower cost, and it fits cases where a verdict isn't needed in real time.

*Assessment prompt.* The one string that carries the instructions, all the messages and the unsafe categories. The grouping happens inside this string, so the request itself is an ordinary one: the function `batch_moderate_messages(messages, unsafe_categories)` calls `client.messages.create` exactly once, and its `messages` parameter contains a lone user turn.

```python
messages=[{"role": "user", "content": assessment_prompt}]
```

*Message ID.* The number that lets Claude point at one message among many. It comes from `enumerate`, so it equals the message's position in the batch, and Claude returns it as the `id` of a violation.

```python
messages_str = "\n".join(
    [f"<message id={idx}>{msg}</message>" for idx, msg in enumerate(messages)]
)
```

*Response object.* The parsed JSON that the function hands back to its caller. The caller iterates over its `"violations"` array. For each entry, the `id` serves as an index into the original list of comments, the categories are joined with commas for display, and the explanation supplies the reason.

```python
response_obj = batch_moderate_messages(user_comments, unsafe_categories)

for violation in response_obj["violations"]:
    print(user_comments[violation["id"]])
    print(", ".join(violation["categories"]))
    print(violation["explanation"])
```

The lookup `user_comments[violation["id"]]` works because `user_comments` is the same list, in the same order, that was numbered when the prompt was built.